**Q: Been clicking through the prompt engineering guides for ten minutes looking for the claude.ai system prompt of Claude Opus 5.5. Where is it filed?**

Look under release notes, not prompt engineering. The Claude Platform docs keep it at https://platform.claude.com/docs/en/release-notes/system-prompts/claude-opus-5-5. The path runs through `release-notes`, then `system-prompts`, and ends with the model name `claude-opus-5-5`.

That page holds the system prompt that Claude Opus 5.5 uses on claude.ai and in the Claude apps. In the prompt engineering area you probably came across "Prompting Claude Opus 5.5", which is a different page about the model's behavioral differences and the prompting patterns specific to it.